**I'd like to preload three or four CA certificates on our MCP tunnel so future renewals are covered. Possible? And how do I tell that an upload took?**

Preloading that many won't work. An MCP tunnel on Claude Platform (research preview), which carries traffic to MCP servers in your private network, holds no more than two active certificates at a time. The second slot lets a new certificate sit beside the old one during a rotation.

To confirm an upload, look at the **Certificates** section of the tunnel's detail page in the Claude Console after clicking **Add certificate**. The list now shows the certificate's fingerprint and expiry, and the slot count in the section header has gone up.